Prompt functionality in an MCP (Model Context Protocol) client covers two operations. The first lists every prompt that the connected MCP server makes available. The second retrieves one specific prompt with variables interpolated into it, meaning that supplied values have been filled into the prompt text. A prompt here is a reusable set of user and assistant messages defined on the server. In the Python client built in the Claude Academy course on Claude with Google Cloud's Vertex AI, the two operations are methods named `list_prompts` and `get_prompt`.